# When a Claude Desktop on 3P move needs an administrator

Users of Claude Desktop on third-party (3P) run the export and import themselves, but some problems end with an administrator. Most of those end in a copy, where the administrator copies the user's application-data directory and related folders to the same paths on the new device.

| Situation | What the user tries first | What the administrator does |
|---|---|---|
| No **Import & export** page in Settings, or no **Export…** button | Nothing | Turns on export and import |
| Export is over 20 GB or 5,000,000 files | **Shorten date range** if offered, a shorter range, then **Export** | Copies the data, if all sessions must move |
| Export stops and saves no file | **Try again** | Copies the data after a second stop |
| Export's last screen lists needed items | The three fixes below, then a new export | Copies the data if items are still listed |
| Code session under **Folders with Code sessions that can’t be imported**, on a Windows mapped network drive, or started without a folder | Nothing, because the session doesn't move | Copies the data |
| Code scheduled task on a Windows mapped network drive | Can create the task again | Copies the data as the alternative |

The fixes for listed items are closing other programs on Windows, updating an old device that runs a version before 6.6395.0, and choosing **Everything** in place of **Last 30 days** or **Last 90 days** for a design or slide deck.

Other missing Code scheduled tasks stay with the user, who copies and trusts the folder, imports again, and creates the task again if it's still absent.